A backend developer at a language school is asked to support live video lessons in the school's React Native app. He needs to know what his server must hold, what it must produce, and what has to be settled before a student connects.

The Video SDK React Native preflight runbook in the Zoom plugin (anthropics/knowledge-work-plugins repository) names three requirements under "Confirm Required Credentials". The Video SDK app credentials, the SDK Key and Secret, are stored server-side. The session token, a JWT, is generated by the backend. The session fields `sessionName`, `userName` and role type are resolved before join.

These items matter for debugging too: the runbook traces a join that fails immediately to an invalid or expired token or a session field mismatch.